# Decision Guide: Diagnosing a Run of the riv2025 Coding Agent Demo

The archived repository anthropics/riv2025-long-horizon-coding-agent-demo runs an autonomous coding agent in an AWS Bedrock AgentCore container. Its CLAUDE.md, in notes on the project state of 2026-02-26, explains several symptoms. The same notes list the configured model as `us.anthropic.claude-opus-4-6-v1`.

**No commit has appeared on the `agent-runtime` branch.** Check how long the session has run. The agent takes 20 to 30 minutes before its first commit, because it accumulates a large batch of files first. Once commits exist, a background push loop and a post-commit hook push them.

**Logs stop after handler init.** Suspect the IAM role. The container executes as `claude-code-agentcore-role`, and the CDK parameter `agentCoreRoleName` has to carry that name. If `cdk deploy -c agentCoreRoleName=...` received the `AmazonBedrockAgentCoreSDKRuntime-*` role instead, the policies for Secrets Manager, SSM and CloudWatch were attached to the wrong role, and the container crashes without any further message. The Makefile's `deploy-infra` target passes the correct defaults automatically.

**Other logs arrive, but your own messages are missing from CloudWatch.** Look at how the messages are written. OTEL auto-instrumentation captures only output from Python's `logging` module, so anything sent through `print()` is invisible. Use `logger.info()` for whatever needs to be seen.

**The agent wrote far more tests than requested.** CLAUDE.md treats test count suggestions as weak constraints: a request for "~50 tests" still produced more than 210. If the count has to be strictly controlled, CLAUDE.md says that enforcement may need to sit in the harness code rather than in the prompt.